A university lab has grant money left at the end of its fiscal year. Dr. Adeyemi considers buying three years' worth of Claude API usage in one purchase, figuring that he can ask for any unused amount back if the project shrinks.

The terms for purchased credits in the Claude Console rule that plan out. These credits are subject to Anthropic's Credit Terms, and they expire one year from the purchase date. The expiration date can't be extended, and all credit purchases are non-refundable. A purchase should therefore match what the lab expects to use within a year of buying. If some credits do lapse, the lab's administrator can see them on the Billing page of the Claude Console, where expired credits appear in the Invoice history.